A service account key file is one accepted way to authenticate Claude Code to Google Cloud, and it is not the only one. A user can instead rely on credentials that already exist in the environment, or on Application Default Credentials supplied by `gcloud`. The choice among these three methods is made in response to a prompt in the Claude Code login wizard for Google Cloud's Agent Platform, the service that used to be called Vertex AI.